**Hi! I'm pretty new to Claude Code and would like UTC times on screen. Is there a menu for that, and what choices does it have?**

Run `/config` in Claude Code (v2.1.257 or later) and set **Time format**, which picks a preset for the `timeFormat` setting. There are four presets:

* `"auto"` behaves as if nothing were set. Each time keeps its built-in format, and the one on the turn duration message follows your locale.
* `"12-hour"` gives a 12-hour clock.
* `"24-hour"` gives a 24-hour clock.
* `"24-hour-utc"` gives a 24-hour clock in UTC and puts `Z` after the minutes, as in `18:05Z`.

For UTC, choose `"24-hour-utc"`. With that preset, Claude Code pays no attention to the separate `timeZone` setting, so a zone configured there has no effect.